# Federation rules in the Claude API

A federation rule is the Claude API object, of type `federation_rule`, that binds an external OIDC identity to Anthropic. The external identity arrives as a JWT. Once the JWT is verified, the rule evaluates its match conditions against it and mints an OAuth access token. This step is called token exchange.

Three properties define the minted token.

**Identity.** The token acts as the rule's `target`. At creation the target is currently always a service account, written as `{"type": "service_account", "service_account_id": "..."}`. A `service_account_name` field also exists. It reports the account's display name at read time, and the API ignores it on writes.

**Workspace.** Each minted token is scoped to a single workspace where the rule is enabled. If the rule is enabled for several workspaces, the caller chooses one at exchange time.

**Lifetime.** The field `token_lifetime_seconds` accepts values from 60 to 86400 and defaults to 3600, which is one hour. Tokens can be shorter-lived than the configured number, because the lifetime is capped at `max(60, min(this value, 2 × remaining assertion validity))` seconds.

An organization creates a rule that it owns with `POST /v1/organizations/federation_rules`. The endpoint does not accept Admin API keys. It needs an OAuth access token that carries the `org:admin` scope, and such a token comes from one of two places: the command `ant auth login --scope org:admin`, or a workload identity federation rule.